Get Current Organization is an endpoint of the Claude API, listed among the beta endpoints in the API reference. It is called with the HTTP method `GET` at the path `/v1/organizations/me`. The endpoint retrieves information about the organization associated with the authenticated API key, meaning the key that the request carries. The result is a `BetaOrganization` object.

```
GET /v1/organizations/me
```